Who makes the eligibility decision determines how a Claude Platform vendor offers zero data retention (ZDR) on Covered Models to its customers. A vendor that does the checking and marking itself has a separate procedure. Where Anthropic has told the vendor that its customers apply directly, Anthropic reviews each application, which may run for several weeks. The customer submits it in the Verification Portal (portal.anthropic.com), starting from an enrollment link the vendor sends. This second arrangement is the end-customer application path.